**Claude Console org here. Do reading and changing the IP allowlist take the same credential?**

Not necessarily. In the beta Admin API for the IP allowlist (header `anthropic-beta: admin-ip-allowlist-2026-10-22`), replacing the list calls for an access token. Reading accepts any of these:

- An access token with the `org:admin` scope
- A Console Admin API key
- A personal key or service account key that isn't scoped to a workspace and whose linked account has the admin role

Watch your environment when you move to a token. The SDK and the `ant` CLI read a token from `ANTHROPIC_AUTH_TOKEN` and a key from `ANTHROPIC_API_KEY`, and they send the key when both are set. Unset `ANTHROPIC_API_KEY` so that the token is used.